On his first day, a new sales hire asks Claude where the team discussed a renewal. He has installed Anthropic's enterprise-search plugin but has not linked any of his work tools yet.

The plugin's `search` skill tells Claude to identify connected MCP sources from the available tool list before searching. MCP sources are services linked through MCP settings. The skill names common ones by placeholder: ~~chat, ~~email, ~~cloud storage, ~~project tracker, ~~CRM and ~~knowledge base. With nothing connected there is nothing to search, so the skill has Claude reply with this message:

```
To search across your tools, you'll need to connect at least one source.
Check your MCP settings to add ~~chat, ~~email, ~~cloud storage, or other tools.

Supported sources: ~~chat, ~~email, ~~cloud storage, ~~project tracker, ~~CRM, ~~knowledge base,
and any other MCP-connected service.
```

He needs to add at least one source, and it can be any MCP-connected service.